**Literals and named types: two ways SDKs express async tools**

Every async tools program on the Claude Messages API sends the same two things over the wire. One is the wait tool, of type `wait_20261101`, which the application answers on its own side while slow work finishes. The other is a `tool_result` block with `status: "running"`, the immediate reply to a slow call. SDKs differ in how the code spells them.

TypeScript and Ruby keep the wire format visible. A TypeScript program writes `{ type: "wait_20261101", name: "wait", max_wait_seconds: 600 }` as an element of an `Anthropic.ToolUnion[]`, and sets `status: "running"` on an `Anthropic.ToolResultBlockParam`. Ruby uses a hash, `{type: "wait_20261101", name: "wait", max_wait_seconds: 600}`, and the same `status: "running"`.

C# and PHP replace those strings with classes and constants. In C#, `new WaitTool20261101 { MaxWaitSeconds = 600 }` goes into a `List<ToolUnion>`, and a `ToolResultBlockParam` receives `Status = ToolResultBlockParamStatus.Running`. In PHP, the tool comes from `WaitTool20261101::with(maxWaitSeconds: 600)`, whose class is `Anthropic\Messages\WaitTool20261101`. The result passes `status: Status::RUNNING` to `ToolResultBlockParam::with(...)`, using `Anthropic\Messages\ToolResultBlockParam\Status`. In these two languages the date `20261101` appears in the class name and the limit follows the language's casing.

The client setup varies as well. A long-running loop allows 10 retries so that a short overload does not end it mid-call:

```text
TypeScript  new Anthropic({ maxRetries: 10 })
Ruby        Anthropic::Client.new(max_retries: 10)
C#          AnthropicClient client = new() { MaxRetries = 10 };
PHP         new Client(requestOptions: ['maxRetries' => 10])
```

PHP is the one among these four that nests the retry count inside `requestOptions`.